Staff across a labor department suddenly can't reach Claude for Government. Each attempt ends with "Invalid signature in response from identity provider". The on-call engineer remembers that the identity team replaced a signing certificate the night before.

This error has three possible causes. The provider may not be signing the SAML assertion, its statement about who signed in, which is required once the SAML section is saved. The provider's signing certificate may have expired. Or the certificate may not be the one in the metadata saved in Claude for Government, which fits the engineer's suspicion.

For an unsigned assertion, set the provider to sign it; no change is needed in Claude for Government. Otherwise, renew the certificate if it expired, then have a tenant administrator paste the provider's new metadata under **Connect with SAML** on the Identity and access page.